Next to a hobbyist's 3D printer, a small computer saves a camera snapshot to disk as `image.png`. The owner wants a Python script to ask Claude whether the print looks failed. The first attempt put the raw file contents into the request, but a base64 image block in the Claude API needs a string in its `data` field.

Three steps produce that string. Open the file in binary mode (`"rb"`), run the bytes through `base64.standard_b64encode`, and call `.decode("utf-8")` so the encoded result becomes text.

```python
import base64

with open("image.png", "rb") as f:
    image_data = base64.standard_b64encode(f.read()).decode("utf-8")

image_block = {
    "type": "image",
    "source": {"type": "base64", "media_type": "image/png", "data": image_data}
}
```

The finished `image_block` belongs in a user message's `content` list, followed by a text block with the question, and the message is passed to `client.messages.create` in the Anthropic Python SDK.